**I structure all my prompts with tags like `<when_to_use>`. Can I do the same in the top YAML block of a custom Agent Skill?**

Not in that block. The Claude API forbids XML tags in both frontmatter fields of `SKILL.md`, the `name` and the `description`, so a wrapper like `<when_to_use>` has to go. Write the description as untagged text. Two more rules apply to it: it can't be empty, and it can hold 1,024 characters at most. The `name` has its own cap of 64 characters and allows only lowercase letters, numbers and hyphens. This frontmatter passes:

```yaml
---
name: invoice-checker
description: Checks invoice totals and flags mismatches. Use when reviewing invoices.
---
```